An admin about to split a Claude Platform organization into workspaces has three jobs spread over time. At the outset, before anything is created, the layout is worked out around usage tracking, access control and billing needs. Next come spend and rate limits, which guard against unexpected costs and keep resources fairly distributed. Later, at intervals, member lists are reviewed to confirm that everyone with access should have it. Planning the structure, setting appropriate limits and auditing access regularly are all recommended workspace best practices.